Approving the specification is outside what leading a Model Context Protocol (MCP) group allows a person to do. The role's authority is over group operations. For Specification Enhancement Proposals (SEPs), the person heading a working group may act as a sponsor, provided the proposal lies within that group's scope. The role with these limits is the MCP group Lead.